**Request hook blocked four page loads in one step. One entry or four? And does Claude get four notices?**

Report four entries; Claude reads one line. With the browser toolset (beta, Python and TypeScript SDKs), your driver adds one refusal to `state_changes` in its state report for every navigation that its request hook blocked.

Python:

```python
anthropic.tools.browser.BetaNavigationRefused()
```

TypeScript:

```typescript
{ type: "navigation_refused" }
```

The SDK merges all the refusals into a single line of text, and that line doesn't include a URL, so it doesn't tell Claude which addresses were blocked. A refusal isn't an API state change, so the line appears outside the `browser_state` block.